Grace drives Claude Code from a wrapper script rather than the terminal interface. She wants the script to switch models through a command and to print whether her MCP servers are up, but she assumed slash commands were off limits without an interactive screen.

Several built-in commands have forms that work in `-p` mode, Claude Code's non-interactive mode. `/model`, `/effort`, `/fast`, `/color` and `/rename` accept their value as an argument, as in `/model sonnet`. Running `/mcp` with no argument prints a text summary of server status:

```bash
claude -p "/mcp"
```

These forms follow each command's own availability notes, so Grace should check that a command is available in her setup before relying on it. Commands that run only in the terminal interface, such as `/login`, remain unavailable in `-p` mode.